**So I've got my lead table from the Apollo plugin's `/apollo:prospect`. What can I do with it from there?**

The skill offers five next actions. You can save all the leads to Apollo, which creates contacts through `mcp__claude_ai_Apollo_MCP__apollo_contacts_create` with `run_dedupe: true` for each lead. You can load them into a sequence: the skill has Claude ask which one and run the sequence-load flow for those contacts. A third choice is a deep dive on any listed company with `/apollo:company-intel`. You may also refine the search by adjusting the filters and re-running it. Finally, export formats the leads as a CSV-style table for easy copy-paste.